**What do I pass to Get External Key in the Claude API, and is there a size limit?**

Terse version: query string, body, or path? Max length?

It goes in the path. The beta Get External Key endpoint, `GET /v1/organizations/external_keys/{external_key_id}`, has one path parameter, `external_key_id`. Its type is string, its value is the ID of the External Key (the CMEK config you want to read), and its maximum length is 2048. A filled-in path looks like this:

```
/v1/organizations/external_keys/ekey_01SDCCSbTxrXDpWc1phhtcfK
```

If you validate the ID before sending the request, check it against that 2048 limit.